A professor of algebra finds files ending in `.first.md` in her run folder and a history suggesting that the closing steps happened twice. She wants to know what went wrong the first time.

This is a fallback in the math-proof plugin's siege skill. When the goal was certified during the rounds, the run takes the SHORT proof tail. If the first finalize reply of that tail begins "MAIN CLAIM: NOT PROVED", the certified chain did not survive the verify query. The skill notes "tail: short, then full" in state.md and renames `r3_verify.md` to `r3_verify.first.md`, with the answer and partial files, if present, becoming `r3_verify.first.answer.md` and `r3_verify.first.partial.md`. Select, commit wave and finalize then run once more as in the FULL tail. The fallback applies at most once, and the second pass carries finalize to the end whatever its reply's first line says.